An organization approved through the Cyber Verification Program, or a similar program, might expect its iOS or macOS app to reach Claude Mythos models or use relaxed safeguards. It can't when the app authenticates from the device as an attested installation, since the app is open to anyone who installs it. Such an app may call every Claude model that's available to all customers, but not models needing special access. These are the model rules for App Attest on the Claude API.